Comparing notes over lunch, two engineers at a ticketing company find that their Google Cloud projects spell Claude Haiku 4.5 differently. One has a hyphen before the date and the other has an at sign, and each assumes the other made a mistake.

Both can be correct, because the spelling depends on who manages the offering. For Claude models before the 4.6 generation, Claude Models on Google Cloud (Google managed) sets the snapshot date off with `@`:

```text
claude-{name}-{major}-{minor}@{YYYYMMDD}
```

That gives `claude-haiku-4-5@20251001`. Claude Models on Google Cloud (Anthropic managed) follows the Claude API format, where a hyphen precedes the date, as in `claude-haiku-4-5-20251001`.

Each engineer should confirm which offering the project uses before copying a value across. For the 4.6 generation and later the difference disappears, since both offerings match the Claude API's dateless format.